**Q: What actually happened with Claude Sonnet 5 pricing on September 1, 2026? I remember a deadline but my notes stop there.**

The deadline you remember was cancelled three weeks before it arrived. Claude Sonnet 5 started out on introductory pricing of $2 / $10 USD per MTok (million tokens), with an increase to $3 / $15 USD per MTok scheduled for September 1, 2026. On August 10, 2026, Anthropic announced that the increase would not occur and that the introductory rate was now the standard price.

For your notes: as of that announcement, $2 / $10 USD per MTok was the regular price of Claude Sonnet 5, and the $3 / $15 figure was withdrawn.